Access Transparency begins recording within 2 hours after it turns on. On Claude Platform, the feature logs each view of your data by someone at Anthropic as an `anthropic_access` event in the Compliance API Activity Feed. Recording is therefore not guaranteed from the first minute: the 2 hours are the upper limit on the time from activation to the start of recording.